**Single sign-on prerequisite for a Claude for Government tenant**

Single sign-on in Claude for Government gained a prerequisite in release 2026.11.19.1. Connecting it for the first time began to require that the tenant have at least one tenant administrator whose address is at a verified domain. The release also added a protection for the period afterward: once single sign-on is connected, the last tenant administrator with an address at a verified domain can't be removed.